Onboarding and workflow guidance have their own component in the Microsoft Ads by Markifact plugin for Claude. A new user can turn to it to learn how to find and run marketing operations with the Markifact plugin, choose connections and accounts, and handle files. That component is named getting-started, and it sits alongside a second component, microsoft-ads.